The test slice in a Claude API preserved-thinking measurement is the set of captured conversations replayed to see whether earlier `thinking` blocks still match the system prompt, tools and messages before them. Its contents decide what a zero means. If most turns in the slice replay thinking blocks, zero breaks is the wanted result. For every other slice, zero signals a broken measurement. The extreme case is a slice with no replayed thinking at all: it scores perfectly and proves nothing about the harness, the application code that builds each request.